**Q: Aren't a list of requirements and a list of steps in a Claude prompt really the same thing? They both end up as numbered lists.**

They can look alike on the page, but they control different things. Quality guidelines, the list of requirements, control what the output looks like. Process steps control how Claude arrives at that output.

Compare two lines from a prompt for a short story about a hidden talent. "Include at least one supporting character" is a quality guideline, because it describes a property of the finished story. "Brainstorm 3 supporting character types that could increase the impact of this discovery" is a process step, because it tells Claude what to do on the way to the story. Use guidelines to describe the result you want and steps to direct the route Claude takes.